**If I pass my own string as the system prompt in the Claude Agent SDK, does it get merged with Claude Code's built-in instructions?**

There is no merge. With a custom string in `systemPrompt` (TypeScript) or `system_prompt` (Python), the Claude Agent SDK sends only what you wrote. The tool guidance and safety instructions found in the `claude_code` preset, the Claude Code CLI's prompt, are not included, so you are responsible for replacing whichever of them your agent still needs.

A custom string is the right choice when the agent has a different surface, identity or permission model than Claude Code, or when it does non-coding work. If what you wanted was Claude Code's prompt plus your own rules, use the preset with `append`, which adds your text after it and removes nothing.